**Changing the 5-minute prompt cache in Claude Code on Google Cloud**

Five minutes is the default cache TTL (time to live) when Claude Code runs on Google Cloud's Agent Platform, formerly Vertex AI, and prompt caching is on without any configuration. The main conversation and the requests Claude Code makes outside it can be given different TTLs if you choose them yourself. For a one-hour TTL, whose cache writes cost more, set `ENABLE_PROMPT_CACHING_1H=1`. To run with no prompt caching at all, the variable is `DISABLE_PROMPT_CACHING=1`.